**Q: What do I hand over at the end of a Zoom SDK upgrade planned with the Zoom plugin's workflow?**

The eighth and last step of the SDK Upgrade Workflow, in the partner-built Zoom plugin of the anthropics/knowledge-work-plugins GitHub repository, produces a final upgrade package with five deliverables:

- A step-by-step upgrade matrix
- A per-hop code/config change list, where a hop is one stage of the upgrade
- A deprecated-to-replacement map
- Risks and rollback notes
- A final target-state checklist

Together they set out the sequence of steps, what changes in code and configuration at each hop, what replaces each deprecated item, what could go wrong and how to roll back, and what the finished state should look like.